**Q: We run our WhatsApp Business through LetsBot. My understanding is that if I connect it to Claude, Claude can only look at my data and summarize it. Is that right?**

No, the LetsBot connector goes beyond viewing. It lets Claude both read and act on your own data in LetsBot, the WhatsApp Business management platform. The listing names six kinds of data: contacts, conversations, messages, labels, bot settings and campaigns. Claude can also turn that data into reports, so summarizing is part of what it offers. The acting side shows in the connector's tool list, which includes `send_text_message`, `update_contact` and `assign_label` alongside reading tools such as `get_contacts` and `get_my_chats`.